A designer hands Rafael a bitmap logo drawn to look crisp at two specific dimensions, plus a vector version that scales freely. Rafael is packaging them for a Model Context Protocol (MCP) server and wants clients to know which dimensions suit each file.

The `Icon` type in the MCP 2026-07-28 schema has an optional `sizes` field for this. It is an array of strings specifying the sizes at which the icon can be used. Each string should be in WxH format, such as `"48x48"` or `"96x96"`, or `"any"` for scalable formats like SVG.

```json
{
  "src": "https://example.com/logo.png",
  "sizes": ["48x48", "96x96"]
}
```

The vector file gets `"sizes": ["any"]`. Rafael makes sure to fill in the field for the bitmap, since a client that receives no `sizes` should assume the icon can be used at any size.